# Tracing an Update: What Each `configs` Entry Ends Up With

This exercise follows one update in Claude Managed Agents (beta) on Amazon Bedrock. A toolset has its own permission policy plus per-tool entries in `configs` (C#, Go: `Configs`), and an entry's policy takes priority over the toolset's.

The toolset currently uses `auto`. An engineer sends an update that changes the toolset's policy to `{"type": "always_ask"}`, which makes calls wait for approval, and treats three entries differently:

| Entry | What the update sends | Outcome |
| --- | --- | --- |
| A, new | The entry, with no policy | Saved with `always_ask`, the toolset's policy in this request |
| B, saved earlier with `auto` | The entry exactly as it was read | Keeps `auto` |
| C, which disables a tool | Nothing | Dropped; the tool follows the toolset's settings |

Two results defeat the engineer's goal. Calls to B's tool can still run without approval. C's tool can become enabled, because an update replaces the agent's `tools` (C#, Go: `Tools`) and a tool whose entry is dropped takes its enabled state from the toolset too.

A correct change to an existing agent begins with two passes:

1. Read the agent. Update it with `{"type": "always_ask"}` on the toolset and on each entry that shows another policy, which covers B.
2. Read the agent again. If any entry still shows another policy, update the agent with `{"type": "always_ask"}` on that entry.

Each of those updates has to carry everything in `tools` that should survive, including C.